**My understanding is that intent.md files only come from someone brainstorming with Claude, and that ones triggered by an alert skip human review. Right?**

Neither part holds. Anthropic's AI-native SDLC playbook lets intent.md, the Markdown proto-spec that begins development work, arrive by several routes: a person has an idea, somebody files a ticket, or an alert surfaces an incident (Stage 6: Maintain covers the alert route). The steps are the same whichever route it takes. An event-triggered intent and a person-originated intent are both written by an agent, and the product owner reviews and corrects the intent.md before it gets committed.